After each hive inspection, a beekeeping app saves the agent's findings under the hive's name. The first inspection saves fine; the second one for the same hive fails every time with HTTP `409`.

In Claude Managed Agents (beta), each note is a memory, a text document located at a `path` inside a memory store. `memories.create` only creates. When the requested path already holds a memory, it returns `409` with `memory_path_conflict_error`, and repeating the call at that path is not the way to change the note.

The error includes `conflicting_memory_id`, the ID of the memory occupying the path. The app reads that value and sends the new text through UpdateMemory, which works by ID:

```
POST /v1/memory_stores/{memory_store_id}/memories/{conflicting_memory_id}
anthropic-beta: agent-memory-2026-07-22

{"content": "Hive 4: queen seen, two new frames added."}
```